A developer at an insurance company groans when management announces another AI tool, expecting one more system to learn and babysit on top of the work she already does.

Andrew Filev, founder of Zencoder, a provider of AI agents for software engineering, stated a goal aimed at that complaint. In Anthropic's Zencoder case study, his aim was to change how enterprise teams approach software development by turning AI into a natural extension of what developers already do, instead of another system to wrangle. He put it this way: "Zencoder wants to change how software gets built by automating the boring stuff so you can focus on what matters." Zencoder's platform, built with the Claude Code SDK, delivers AI coding agents that integrate directly into developer workflows, including VSCode and the JetBrains suite.